**Q: Which Claude models did Anthropic highlight for its big migrations, and why those?**

Anthropic's July 16, 2026 article on code migrations with Claude Code described Claude Fable 5 as its most capable generally available model. It said Fable 5 and Claude Opus 4.8 are particularly good at delegating, directing, and verifying parallel workstreams with subagents while finding multiple paths toward stated goals. Jarred Sumner, who ported Bun from Zig to Rust, and Mike Krieger, who ported a Python codebase to TypeScript, both used Fable for key steps. They used it particularly in an advisory pattern, which drew on multiple model classes to optimize token consumption.